Claude traces from an event-ticketing chatbot vanished from the monitoring dashboard on the day the monitoring vendor revoked last quarter's secret. A scheduled task was supposed to hand Anthropic the replacement secret, and it sent an API key to do so.

That secret lives in the request headers of a Claude API telemetry destination, the setting that says where OpenTelemetry spans go and how to authenticate there. When the API refuses the key on an update, the destination keeps its old credentials. Deliveries then fail once the observability platform revokes them, so the symptom can appear later than the refused request.

On the Claude API platform, a rotation job should send an `org:admin` token for a service account with the admin role, not an API key. A Console Admin API key is always refused for destination changes, and other API keys are refused by default.